For a finance seminar, a teaching assistant runs a notebook in which an agent answers questions about company filings. The cell output mixes reasoning steps with the conclusion, so he has been copying the last paragraph by hand into a cell for the projector.

He can read the final text directly. In the Claude Cookbook's LlamaIndex ReAct agent tutorial (March 2, 2024, Python, with Claude Opus 5.5 set as the LLM), `agent.chat()` on a `ReActAgent` returns an object whose `response` attribute holds the final answer. With the result stored in a variable named `response`, the text is `response.response`. The notebook shows it in a 20px paragraph:

```python
from IPython.display import HTML, display

response = agent.chat("What was Lyft's revenue growth in 2021?")
display(HTML(f'<p style="font-size:20px">{response.response}</p>'))
```

In the notebook's output, this display held only the answer about Lyft's growth, without the Thought, Action or Observation lines.